A real estate agent linked her Google files to Claude last week and has been using it to read listing sheets. Today she wants to know what a buyer wrote to her about the inspection and when the walkthrough is booked, and she assumes the one Google link covers messages and appointments too.

The connection she made is the Google Drive connector, and its job is files: Claude uses it to search her Drive and read what it finds, such as the listing sheets. Email and calendars have their own connectors. To have Claude search her email for the buyer's message, she uses the Gmail connector. To have Claude search her calendar for the walkthrough, she uses the Google Calendar connector. Google Drive remains the right choice when the answer is in a document, spreadsheet, or other stored file.